**If my export job runs twice for the same Claude Managed Agents session, what happens to the local copies? Also, do I have to close anything after downloading? I'm on the Anthropic Java SDK.**

One snippet settles both points:

```java
try (var download = client.files().download(entry.id())) {
    Files.copy(download.body(), outDir.resolve(entry.id()), StandardCopyOption.REPLACE_EXISTING);
}
```

`client.files().download(...)` takes the file ID and is opened in a try-with-resources block, which closes it for you. Its `body()` is what you hand to `Files.copy`. The target, `outDir.resolve(entry.id())`, names the local copy after the file ID inside your output folder, and `StandardCopyOption.REPLACE_EXISTING` overwrites a copy that is already there. A second run therefore replaces the earlier files. Here `entry` is a downloadable item from the session's file listing.